**`AgentToolContext`**

`AgentToolContext` is the execution context for tool calls in the Python, TypeScript and Go SDK helpers for self-hosted sandboxes in Claude Managed Agents, which is in beta. It defines the working directory and the path policy, and it can download the session's skills. `EnvironmentWorker`, the helper that handles polling, setup and tool runs end to end, manages the context automatically. Code that uses the session tool runner sets one up itself.